A data team upgrades its Python spreadsheet-cleaning agent to version 1.0 of the Python SDK. The agent relied on a tool runner setting that summarized long conversations automatically, and that setting is no longer supported.

The setting was `compaction_control`, which enabled client-side compaction: the SDK had Claude summarize the conversation and replaced the history with the summary. The Python SDK removed it in v1.0, so its tool runner lacks it in v1.0 and later. The C#, Go, Java and PHP SDKs are in the same position, as each includes a tool runner that does not support `compaction_control`.

In all five languages, the replacement is server-side compaction at a token threshold, which runs on Anthropic's servers and works with the tool runner. The team passes the `compact_20260112` edit in the request's `context_management` parameter:

```python
context_management={"edits": [{"type": "compact_20260112"}]}
```